Five sports sites sit on the search list of a fantasy football assistant, but results only ever come from three. The agent's code looks right, and the developer has not touched it in weeks.

A likely place to look is the Capabilities page of the Claude Console. The organization's web search settings there also govern `web_search` in a Claude Managed Agents session (beta header `managed-agents-2026-04-01`). When the organization restricts web search domains, the agent gets only results that pass both filters: the organization's restrictions and the agent's per-tool lists (`allowed_domains` or `blocked_domains` on the agent toolset). A site the agent allows but the organization excludes never appears, so the organization's setting has to change for those two sites to return.

The page holds a stronger switch too. If an administrator disables web search, each `web_search` call hands the agent an error result, and the session carries on.